An operator checking on self-hosted Claude Managed Agents workers can read four values about their work queue: `depth`, `pending`, `oldest_queued_at` and `workers_polling`, delivered in an object of type `work_queue_stats`. The request authenticates with `x-api-key` and uses the `managed-agents-2026-04-01` beta header. It should come from outside the worker host, where an organization-scoped key would be exposed to agent tool calls. REST offers `GET /v1/environments/{id}/work/stats`, the CLI offers `ant beta:environments:work stats`, and the Python SDK call is:

```python
stats = client.beta.environments.work.stats(environment_id)
```